**Glossary: speed and limit terms for fast mode on Claude Platform**

Fast mode is the premium setting under which supported Claude models generate output faster. These terms come up when measuring and operating it.

**OTPS (output tokens per second).** The rate of generation, and the metric that fast mode improves. The gain is most visible with streaming messages, which fast mode supports.

**TTFT (time to first token).** The delay before output begins. Fast mode's speed benefit does not apply to it.

**Fast mode rate limit.** A dedicated allowance, kept apart from standard rate limits. Going over it produces a `429` error. On Claude Models on Google Cloud (Google managed), rate limits and quotas are managed by Google Cloud.

**`retry-after`.** The header on that `429` response. It says when capacity is available.

**Shared limit.** Claude Opus 5.6 and Claude Opus 5.5 use a single fast mode rate limit on platforms where both have fast mode.

**Ramp limits.** A further constraint, which fast mode has its own version of. When fast mode usage rises sharply, a `429` can arrive although the rate limit has not been reached.

**Status headers.** Six response headers report the fast mode rate limit:

| Value | Input | Output |
| --- | --- | --- |
| Maximum tokens per minute | `anthropic-fast-input-tokens-limit` | `anthropic-fast-output-tokens-limit` |
| Tokens remaining | `anthropic-fast-input-tokens-remaining` | `anthropic-fast-output-tokens-remaining` |
| Time the limit resets | `anthropic-fast-input-tokens-reset` | `anthropic-fast-output-tokens-reset` |

**Rate limits page.** The page in the Claude Console that shows an organization's fast mode rate limits.